A common concern holds that AI will make research teams smaller. At the Garvan Institute of Medical Research, which has adopted Claude across research, operations and administration, one senior leader predicted different work, not fewer people: menial tasks would go to AI agents, and those jobs would become "much more high-level thinking roles." The forecast belonged to Chief Scientific Officer Sarah Kummerfeld, who told Anthropic she did not see Garvan's workforce shrinking.